**Q: New gateway admin here. We route to a Claude model through a custom alias, and Claude Code doesn't know which model that is. How do I tell it what the alias can do?**

Use `modelOverrides`. In the settings you distribute to your developers, add a `modelOverrides` entry that maps the Anthropic ID of the underlying model to your gateway alias. Claude Code then gives the alias the capabilities of the model behind it. For example, if the alias fronts `claude-opus-4-8`, map that ID to the alias name. Because this is a client-side setting, it applies to every connection method: the Amazon Bedrock or Google Cloud's Agent Platform format, the Anthropic Messages format, and Claude apps gateway sign-in.